**"The background service lacks this terminal's key or token": what's the fix?**

*Claude Code. Trying to get at a session, and it says the background service lacks a key or token. What do I run?*

Resume the session with `claude --resume`. Your current terminal has a key or token that the Claude Code background service doesn't have, and Claude Code reports that gap as follows:

```
Run claude --resume <id> — the background service lacks this terminal's key or token
```

The first half of the message is the instruction. Run this command, with the session's ID in place of `<id>`:

```bash
claude --resume <id>
```

The second half gives the reason for the instruction, which is the key or token missing from the background service.